**Q: Is there a Claude plugin for building financial models in Excel?**

Yes. Model Builder is a plugin in the Claude marketplace, listed at claude.com/marketplace/plugins/model-builder. Its tagline reads "DCF, LBO, 3-statement, comps - live in Excel", which names the four kinds of financial model it builds. DCF stands for Discounted Cash Flow, used here for equity valuation. LBO stands for Leveraged Buyout, a type of private equity transaction. A 3-statement model covers the Income Statement, Balance Sheet and Cash Flow Statement. Comps are comparable company analyses. The listing for Model Builder has an "Add to Claude" link.